Actively AI's per-account agents, which the Actively plugin makes accessible inside Claude, draw on two kinds of input according to the plugin's listing in the Claude marketplace. One is a company's internal context, for which the listing gives CRM data, call transcripts and emails as examples. The other is external signals. The listing says the agents synthesize across both to produce actionable intelligence.